Onboarding new hires, keeping frontline teams informed, spinning up training and turning platform data into clear reports are jobs that one Employee Experience platform vendor says can all be handled from a conversation with Claude. The claim is Oneteam's, made in the Claude marketplace listing for the Oneteam connector, and it describes the uses that the company considers the connector suited to.